Priya runs cell assays in a small lab and keeps hearing colleagues talk about how they use AI. She wants structured training, but her days are broken into short gaps between incubations, and she cannot block out a full afternoon.

AI Fluency for Scientists (beta), a Claude Academy course, suits that kind of schedule. It teaches working scientists how to approach their work in an AI-fluent way. The course has 40 lessons and takes about 3 hours in total, and each lesson runs 2 to 7 minutes, so Priya can finish one while a plate sits in the incubator. Most lessons are hands-on exercises in Claude, so she should have Claude open as she goes. The course does not award a completion badge, so she should not expect one for her training record.